**First time using the Claude Plugins API. The URL for setting an installation setting has two blanks in it, and I'm not sure what to put in either one.**

The path of Set Plugin Installation Setting, available to Claude Enterprise organizations, is `/v1/organizations/plugins/{plugin_id}/installation_settings/{target}`, and both blanks are string path parameters.

`plugin_id` is the ID of the Plugin, which starts with the prefix `plugin_`, for example `plugin_01JyHfbRkZvD1gW7oTqXc3Ne`.

`target` says whose setting you are writing. Use the literal word `organization` to write the Plugin's organization-wide setting. To write one RBAC Group's own setting instead, use that group's ID, which starts with `rbac_group_`. Be aware that writing to `organization` stops the Plugin from inheriting its marketplace's default.